An investor relations manager corrects one competitor's revenue figure in a peer spreadsheet and sees that the margin beside it does not move. Someone had typed the percentage in by hand.

The comps-analysis skill in Anthropic's anthropics/financial-services repository, which guides Claude in building comparable company analyses, forbids this. Every derived value, whether a margin, a multiple or a statistic, must be an Excel formula referencing input cells and never a pre-computed number pasted in. With Python and openpyxl, that means writing the formula string:

```python
cell.value = "=E7/C7"
```

and not the computed result:

```python
cell.value = 0.687
```

The skill's reason is that the spreadsheet model must update automatically when an input changes. It calls a hardcoded margin "a silent bug waiting to happen". With a formula in place, the manager's corrected revenue would flow through to the margin.